**Why sessions under the HIPAA configuration open in auto mode**

A terminal or VS Code session that opens in auto mode, in an organization using the Claude Code + Cowork HIPAA configuration, reflects a default set in Claude Code 2.1.326, released November 16, 2026. From that version, the server-side classifier that checks auto mode actions for other organizations also covered these ones, on a direct Anthropic API connection. To turn this default off, the control to use is `disableAutoMode`.